A small translation agency runs the link between Claude and its glossary server with Docker Compose. Its developer is tempted to paste in whichever image digest he finds first. Preparing a Claude Enterprise MCP tunnel upgrade on Docker Compose calls for more care: only digests that he verified or built belong in the configuration, because the daily renewal also runs the image in `PROXY_IMAGE`.

In the install's deployment directory he opens `.env` and looks at `PROXY_IMAGE` and `TUNNEL_CLIENT_IMAGE` one at a time. If he just rebuilt an image on the new release to include a forward proxy's CA, and pinned its digest, he keeps that value. For any other image he sets the new digest from the MCP tunnel releases page, after the release has passed cosign verification.